A platform engineer named Tomás collects OpenTelemetry (OTEL) traces from his team's Claude Code sessions. In his trace viewer, tool calls made by subagents running in the background did not sit under the step that launched them, and he could not tell which agent had made which call.

Version 2.1.145 of Claude Code addressed this in two ways. It added two attributes, `agent_id` and `parent_agent_id`, to the `claude_code.tool` spans, the spans recorded for tool use. It also fixed trace parenting, so that spans from a background subagent nest under the Agent tool span that dispatched it. After upgrading to 2.1.145, Tomás can follow the nesting from the dispatching Agent call down to its subagent's work and read the two attributes on each tool span.